**Members' personal preferences in the Claude Compliance API**

Among the resources of the Claude Compliance API is a listing of the personal preferences that an organization's current members have saved. It is served by `GET /v1/compliance/organizations/{org_uuid}/user_preferences`, an endpoint that is in beta. The single path parameter, `org_uuid`, is the UUID of the organization to be listed.

Two pieces of text make up a member's preferences. The first is "Instructions for Claude", which the member writes in their personal settings and which the response carries in the field `conversation_preferences`. The second is "Global instructions" for Cowork, Claude's desktop agent, and it arrives in the field `cowork_global_instructions`. Both strings have their leading and trailing whitespace removed before they are returned. Either field is `null` when the member never set the text, when the member cleared it, or when the API withholds it after a domain claim or an account move.

These settings belong to the person's account and not to the organization. Someone who is a member of two Enterprise organizations therefore shows identical text under both UUIDs. If that person's "Instructions for Claude" read "Always answer in British English.", the listing for each of the two organizations returns that same sentence.

The plan of the organization determines whether the endpoint answers at all. Only Enterprise organizations are supported. A request that names any other kind of organization, for example a Console organization or an organization on the Team plan, receives a 404.